For a real estate listing generator, a developer starts each reply herself: the last entry in `messages` is an assistant turn reading "Listing:", so the model continues from there. She also sets `temperature` for livelier wording. On Claude Fable 5.2, the Messages API answers with a 400 error.

Writing the start of the assistant message is called prefill. Claude Fable 5.2 and Claude Mythos 5.2 return a 400 error for it, as Claude Fable 5.1 does. The replacement is a system prompt instruction. She deletes the partial assistant turn and adds a line to `system`, such as "Begin every reply with 'Listing:' and add no preamble."

The sampling settings should go too. Requests to Claude Fable 5.2 and Claude Mythos 5.2 should omit `temperature`, `top_p`, and `top_k`, the same guidance that applies to Claude Fable 5.1.